Two siblings share a home PC, and each runs sandboxed coding tasks in a separate project folder. Tomás asks whether his sister's tasks could change or see his project.

They cannot change it, but they can read it. Anthropic Sandbox Runtime (srt) on Windows (alpha) keeps the write grant on each `allowWrite` root, a directory listed as writable, between sessions. Each kept root is tied to an identifier of its own, and only a session given that root carries the identifier in its token. A session in one project therefore cannot write another project's kept root.

Reads are not separated this way. Any sandboxed session can read a kept root, whether or not the root is in its lists, until the grant is removed. That includes sessions started by other users of the computer, because the sandbox account and group are one per machine.